**I'm mostly curious about agents, the kind of thing where Claude codes or operates a computer. Does the Amazon Bedrock course on Claude Academy get into that, or does it stop at prompts and API calls?**

It gets there in "Agents", the last subject part of "Claude with Amazon Bedrock". Four lessons come first: Claude Code in action, enhancements with MCP (Model Context Protocol) servers, parallelizing Claude Code and automated debugging. Operating a computer is the subject of the next two, "Computer Use" and "How Computer Use works". A lesson on the qualities of agents finishes the part, and the course's final assessment quiz follows it.